A new hire at a podcast-hosting company inherits the deployment that links Claude to the private analytics MCP (Model Context Protocol) server. He finds a container made by Cloudflare, not Anthropic, and guesses that it is some kind of agent.

The container is cloudflared, Cloudflare's open-source tunnel connector and one of the two containers in an MCP tunnel stack on Claude Platform. MCP tunnels are in research preview and need an access request. cloudflared initiates the outbound-only connections from the company's network to the tunnel edge, the Cloudflare servers it dials. It then carries encrypted traffic between that edge and the other container, the proxy, which is Anthropic's routing component.

His guess was wrong: cloudflared has no relation to a Managed Agent. The phrases "outbound connector" and "tunnel connector" both refer to cloudflared.